**I run Claude Code on my laptop all day, so I figured my monthly recap in the Claude app would be wall-to-wall coding. Shouldn't all those sessions be counted?**

They won't be if they ran only on your computer. Claude's monthly recap, the usage summary on the Reflect page, reads sessions and tasks that run in the cloud. It is designed to exclude Claude Code sessions and Cowork tasks that run only on your computer, cloud sessions where Anthropic can tell that Claude used a tool on your computer, phone or browser, and sessions that use a health integration or your linked accounts in Personal Finance. The time you have Claude open during those excluded sessions is still recorded.